The first 100 words of a page should contain its primary keyword, which should then recur naturally without over-stuffing. That same keyword belongs in the H1 heading tag, of which a page should have exactly one. Secondary keywords, meaning supporting terms and variations, go into H2 and H3 headings where they fit naturally, and those headings should follow a logical hierarchy. These checks are part of the on-page audit in `/seo-audit`, a skill in Anthropic's Marketing plugin (anthropics/knowledge-work-plugins).